Players of a tabletop adventure run by a Go game-master bot see narration unfold live, and each finished turn goes into a campaign log. Scene descriptions use no functions; combat lets Claude call a dice roller. The developer wonders whether one saving routine suits both.

In the Claude API Go SDK, each streaming style delivers its finished message differently. A plain stream from `client.Messages.NewStreaming` leaves assembly to the caller and has no `GetFinalMessage()`:

```go
message := anthropic.Message{}
for stream.Next() {
    if err := message.Accumulate(stream.Current()); err != nil { log.Fatal(err) }
}
if err := stream.Err(); err != nil { log.Fatal(err) }
```

Combat uses the beta streaming tool runner from `client.Beta.Messages.NewToolRunnerStreaming`. It builds each message and runs the tool calls itself, so no `Accumulate` calls are required. After iterating `runner.AllStreaming(ctx)`, the last message takes one line:

```go
message := runner.LastMessage()
```